**I figured any vendor that inventories our MCP servers would also end up reading everyone's Claude chats. Is that unavoidable?**

It's avoidable. Salt Security's integration with the Claude Compliance API works through a single read-only scope that never touches prompts or conversation content. Security teams get a continuous, authoritative inventory of every MCP (Model Context Protocol) server connected to Claude Enterprise, tracking which servers have been added, which have been removed, and which are active.

To set it up, have your Claude Enterprise organization's Primary Owner enable the Compliance API, which only that role can do. Then create an access key and follow the Salt Security setup guide.